`schwab-as-list-transactions` is a Schwab tool whose date window takes both of its dates. It refuses `filterStartDate` without `filterEndDate`, and it likewise refuses `filterEndDate` without `filterStartDate`. The Schwab read rules in Anthropic's Claude for Financial Advisors plugin give Claude two valid choices: supply both dates, or supply neither and get the tool's default window.